# Self-test: reading Compliance API Activity Feed entries

**1. An Admin API key is used to fetch the Activity Feed, a Compliance API endpoint. Which `actor.type` does that call produce?**
It produces `api_actor`, with `api_key_id`, `ip_address`, and `user_agent`. Compliance API calls get this type from Compliance Access Keys and Admin API keys alike, as do Claude API requests made with a customer-issued key. `admin_api_key_actor`, identified by `admin_api_key_id`, is for an organization admin managing users, invites, workspaces, or API keys with an Admin API key.

**2. Where is the email address on an `sso_login_initiated` activity?**
Sign-in has not completed at that point, so the actor is `unauthenticated_user_actor` and the field is `unauthenticated_email_address`, alongside `ip_address` and `user_agent`.

**3. A change arrives from Microsoft Entra ID through SCIM directory sync. What identifies it?**
The actor is `scim_directory_sync_actor`, which also covers providers such as Okta and JumpCloud. It holds `workos_event_id`, `directory_id`, and `idp_connection_type`. The last can be null, with `AzureSCIMV2` and `OktaSCIMV2` as example values.

**4. Five `claude_file_viewed` activities exist for one file. Did someone open it five times?**
That cannot be concluded. Each activity marks a Claude app loading the file from Anthropic's servers, with no deduplication. Apps may load in the background or display a cached copy without loading, and web, desktop, and mobile differ, so counts match neither screens viewed nor messages sent.

**5. How is that file's name found?**
Pass its `claude_file_*` ID to the matching metadata endpoint with a Compliance Access Key scoped `read:compliance_user_data`. Project documents use `claude_proj_doc_*` and artifacts use `claude_artifact_version_*`. The lookup fails to be possible after deletion or when the activity carries no such ID.